**Sales plugin for Claude Cowork**

The Sales plugin is a bundle of 8 skills for Claude Cowork, covering account research, call prep, pipeline review and account health. For the workflow that extracts themes from call transcripts, the plugin is optional: none of the steps require it. If an admin manages plugins and has not yet made the Sales plugin available, the user can skip it and carry on.